**Claude seems to reason less late in a long chat**

*So I've got these sessions that run on and on, and early on Claude thinks things through, but far into the conversation a tricky question gets much less thought. Am I imagining this?*

You're seeing expected behavior. With adaptive thinking, where Claude sets its own reasoning depth for every request, the thinking per request tends to shrink as the conversation gets longer. When a difficult turn arrives late, steer it from the prompt. End that user message with:

```text
Please think hard before responding.
```

The line steers that one turn, and the cached prompt is left unchanged. You can check the effect in the Messages API response by reading `usage.output_tokens_details.thinking_tokens`.